Priya is a platform engineer who keeps her company's Anthropic organization in Terraform. Her workloads sign in with tokens from an outside identity service, and she wants her configuration to read the record of that trust relationship.

The Anthropic Terraform provider has a data source for this purpose, `anthropic_federation_issuer`. It represents a registered external OIDC identity provider, meaning an outside identity provider (IdP) that the organization trusts for the RFC 7523 jwt-bearer grant. A data source reads an existing record, so Priya can refer to the issuer elsewhere in her configuration.

The provider is in public beta, and breaking changes may require updates to a configuration. `terraform init` installs it from the Terraform Registry for any configuration that uses this source address, which is the only official one:

```hcl
source = "anthropics/anthropic"
```